A wrong OAuth client ID, a client whose user type leaves out the person signing in, or a client that the Google administrator hasn't yet allowed are the three things to rule out for one sign-in failure in Claude Desktop on 3P. They matter when the app connects to Claude Models on Google Cloud (Anthropic managed), the Anthropic-operated Claude API billed through Google Cloud, using in-app Google sign-in through the browser (Claude Desktop 19.28495.1 or later). The symptom that calls for these checks is a page from Google that reads "Access blocked".